**Since Claude Sonnet 5.6 has preserved thinking on Azure-hosted Foundry, I'm assuming it's covered everywhere. Same for Claude Fable 5.1, which I saw on Amazon Bedrock?**

Each has exactly one gap, and it's the platform where you saw the other model. Preserved thinking determines whether a model can use thinking blocks sent back from earlier turns.

| Model | Amazon Bedrock (not bedrock-runtime) | Microsoft Foundry (hosted on Azure) |
| --- | --- | --- |
| Claude Sonnet 5.6 | Not listed | Listed |
| Claude Fable 5.1 | Listed | Not listed |

Both models are listed on the remaining platforms: the Claude API, Amazon Bedrock (bedrock-runtime), Claude Platform on AWS, both Claude Models on Google Cloud offerings, and Microsoft Foundry (hosted on Anthropic).